Limiting how often an executor model consults its advisor over an entire conversation is the application's job on the Claude API, because the beta advisor tool has no built-in setting for it. Keep a client-side tally, and once it hits your limit, omit the advisor tool from `tools`. Stripping earlier `advisor_tool_result` blocks is unnecessary. Check for thinking blocks first, though: with those in the history, removing the tool risks a 400 error, which is avoided by setting `thinking.block_binding.prefix_mismatch_behavior` to `"drop_block"`.